The Dragonboat plugin for Claude includes five tools whose names begin with `get_`. Their names refer to custom fields, organization integrations, portfolio item integrations, portfolio item PDLC deliverables and system field names. The plugin's listing in the Claude marketplace gives the exact identifiers like this:

```
get_custom_fields
get_org_integrations
get_portfolio_item_integrations
get_portfolio_item_pdlc_deliverables
get_system_field_names
```